**`Tool(param:value)` permission rule syntax**

`Tool(param:value)` is a syntax for permission rules that Claude Code added in version 2.1.178. A rule written in this form matches a tool's input parameters, and the `*` wildcard is supported. The following example targets the Agent tool's `model` parameter with the value `opus`, and it can be used to block Opus subagents:

```
Agent(model:opus)
```